**Q: On our Macs, Claude Desktop on third-party (3P) has an older user profile plus a new machine profile. I assumed the two could stay side by side, but users get the claude.ai sign-in screen.**

Having both is one of the common causes of that screen. On macOS, Claude Desktop on 3P can show the standard claude.ai sign-in screen instead of the home screen when a device has both a user profile and a machine profile for the app. The screen means that the configuration was not read.

Fix it in this order: first copy the keys that you still need from the user profile into the machine profile, then remove the user profile. If the app was running when you made the change, fully quit and relaunch it.